**Is it harmless to allow a header-echo debugging host on a vaulted key?**

*To check my requests, I want my Claude Managed Agents session to call a service that prints back whatever headers it receives. The real key lives in the vault and not the sandbox, so I assume nothing can leak.*

That setup would leak the key. Vaulted credentials are deliberately never placed in the sandbox, so code running there can't read them, including code the agent wrote under prompt injection. The exception is a service that sends the secret back. Anthropic adds the real value after the request leaves the sandbox, and responses come back unredacted. An endpoint that echoes request headers therefore returns the actual secret to sandbox code. Allow only hosts you trust to receive the credential.